The `pending` status on a remote session, one that runs in the cloud, means that the session has not started and has no transcript yet. During that time the Claude Compliance API endpoint `GET /v1/compliance/apps/sessions/remote/{session_id}/messages` returns 404 with `Remote session not found.` Retry once the session has left `pending`. That message is not proof of a pending session, because a `cse_...` ID that does not exist or whose session was deleted receives it as well.